Between five and ten key competitors appear in the report's Competitive Landscape section, while its Management Team section pairs the governance structure with bios of three to four key executives at 300-400 words apiece. Six other sections accompany those two: Company Description, Company History, Products & Services, Customers & Go-to-Market, Industry Overview and TAM (total addressable market) Analysis. Task 5 of the initiating-coverage skill in anthropics/financial-services groups all eight under the heading "Company 101".